**I just installed the Commercial Counsel plugin from claude-for-legal. What happens the first time I use it, and should I have anything ready?**

On first use, the plugin runs a cold-start interview, a conversation of about ten minutes that learns how your team works. You can run or re-run it with:

```
/commercial-legal:cold-start-interview
```

It asks about your playbook positions, your escalation rules and your pain points, described in the README as "the thing that makes you groan when it hits your desk."

Have 5-10 recent signed agreements ready, because the interview asks for them next so it can see your positions in practice. More is better, and 20 gives a clearer pattern.